**We expect our support volume to grow a lot. I've always figured a scheduled job that fetches tickets for Claude to classify would scale best. Am I right?**

Of the two ways to integrate a Claude ticket router, the scheduled one is not the scalability pick. Push-based integration is the more web-scalable approach. In that design, the support ticket system sends a webhook event to your routing service, which classifies the ticket's intent with Claude and routes it. The scheduled design you describe is called pull-based, and its advantage is easier implementation. Before committing to push, check two things: you have to expose a public endpoint for the webhook events, and the choice depends on what APIs your ticketing system offers.